# Decision guide: should this workload use programmatic tool calling?

On Claude Platform, programmatic tool calling means that Claude writes a script which calls your tools within a code execution container, instead of returning to the model for every call. It requires code execution tool version `code_execution_20260120` or later. It is stable on the Claude API, Claude Platform on AWS, Claude Models on Google Cloud (Anthropic managed) and Microsoft Foundry (hosted on Anthropic). Claude Haiku 4.5 does not support it.

**1. Are the tools eligible?** MCP connector tools cannot be called from code. Neither can `computer_toolset_20260801` (computer use) or `browser_toolset_20260801` (browser use), since `"direct"` is the only value their `allowed_callers` field accepts.

**2. What shape is the work?** You pay a small fixed overhead for container startup and script generation. In return you can save heavily on tool-result tokens and model round trips.

| Workload | Fit |
| --- | --- |
| Fan-out or parallel work, such as checking 50 endpoints or looking up 20 records | Strong |
| Large results that code can filter, aggregate or summarize before Claude sees them | Strong |
| Agentic search and retrieval, dominated by repeated queries and result filtering | Strong |
| Strict sequences where Claude must reason over each result before the next call | Weak, because the round trip remains |
| A few calls with small responses, especially on a conversation's first turn | Weak, because overhead can exceed savings |
| Tools that need immediate user feedback between calls | Weak |

**3. Still unsure?** Take a representative sample of your traffic and compare billed input tokens with `allowed_callers` set against the same traffic without it. Enable the feature broadly only after seeing that comparison.